**A staff-only tool on Google Cloud**

An analyst-developer at a furniture manufacturer has built two things in one Google Cloud project: a chat assistant for colleagues and a script that has Claude analyze factory output spreadsheets. While linking the project to the company's Anthropic organization in the Verification Portal, he is asked what the account is used for, and he isn't sure which label covers tools like his.

**Internal use** is the match. In the portal's question, which can appear for an AWS account or a Google Cloud project, **Internal use** means assistants, coding help, or data analysis for you or your team. His chat assistant serves colleagues and his analysis script serves his team, so both qualify.

He selects **Internal use** and goes on to **Verify**. The other answer, **Customer use**, is for a product or service that people outside the business use.